**Claude Code hangs for minutes at startup on Bedrock**

*We use Claude Code with Bedrock and get credentials from an `awsCredentialExport` helper. On our office network, which limits outbound traffic, launching it sits there for several minutes. Is the helper broken, or is this known?*

This matches a known bug. A multi-minute startup hang affected Bedrock users who ran an `awsCredentialExport` helper on networks with restricted egress, and Claude Code 2.1.206 fixed it on July 9, 2026. Your description has all three ingredients: Bedrock, that helper, and limited outbound access. Run `claude --version`, and if the number is lower than 2.1.206, update Claude Code before you spend time reworking the helper.